When Sales, Legal, Finance and Marketing each run a curated bundle that an admin has provisioned, an organization has a Claude Cowork plugin for every department. Anthropic's guide "Deploying Claude across your organization" places that arrangement at the highest step of its maturity model for Cowork adoption and labels it Level 4, the last of the five levels that start with chat Q&A at Level 0.